**Besides auth, which headers go on a Messages request?**

*Token part is sorted via `ant`. What else do I set when curling `/v1/messages`?*

Anthropic's example request with `ant` CLI credentials sends three headers in total: `Authorization: Bearer` with the access token, `anthropic-version: 2026-10-21`, and `content-type: application/json`.

```bash
curl https://api.anthropic.com/v1/messages \
  -H "Authorization: Bearer $(ant auth print-credentials --access-token)" \
  -H "anthropic-version: 2026-10-21" \
  -H "content-type: application/json" \
  -d '{
    "model": "claude-opus-5-6",
    "max_tokens": 256,
    "messages": [{"role": "user", "content": "hi"}]
  }'
```

So beyond the token, you add the version header and the JSON content type. Notice that `x-api-key` is absent: it is only for API keys, and this call to the Claude Messages API authenticates with the access token from `ant auth login`.